A web search definition in the beta Messages API of Claude Platform can carry domain lists (`allowed_domains`, `blocked_domains`), a usage cap (`max_uses`), a `user_location`, a caller list (`allowed_callers`), and the `cache_control`, `defer_loading` and `strict` settings. All of these are optional. One version accepts those eight and also a ninth optional field, `response_inclusion`: the tool with `type: "web_search_20260318"`.

```json
{
  "type": "web_search_20260318",
  "name": "web_search",
  "blocked_domains": ["example.com"],
  "response_inclusion": "full"
}
```